Every release of a coworking space's desk-booking agent reapplies the whole Helm setup. The developer left the tunnel's identifier blank on day one, and she now fears that each release leaves another unused connection in the Claude Console.

That does not happen with the Helm chart for MCP tunnels on Claude Platform (research preview). With programmatic access, the chart's setup component creates a tunnel during install when the ID is empty:

```yaml
tunnel:
  id: ""
```

It then stores the new tunnel's ID and domain in the `mcp-tunnel` Secret. Whenever the setup component runs again, in an upgrade or a token rotation, it reuses the tunnel ID from that Secret and never creates a second tunnel. Had she wanted to attach to a tunnel made in the Console, she would have set `tunnel.id` to its `tnl_...` ID instead of leaving it empty.